Three engineers at a monitoring startup are arguing over a roadmap. One wants agents to call their HTTP endpoints directly, another wants a shell tool, and the third wants a protocol server. Their lead assumes only one can win.

Anthropic's view, from its April 22, 2026 post on connecting agents to production systems, is that mature integrations will ship all three, each with its own role. The API is the foundation. A command-line interface (CLI) serves local-first environments, where the agent has a filesystem and a shell. The Model Context Protocol (MCP), which standardizes auth, discovery and rich semantics between agents and servers, serves cloud-based agents. The lead can therefore treat the three proposals as parts of one integration, matched to where each customer's agent runs.